`coverage.prunedBuckets` records, in the Claude Security plugin for Claude Code, which research groups went without a research lens. Each entry is a group's name followed by `:memory-and-unsafe`, meaning none of that group's researchers was asked about memory-safety bugs. The workflow decided this from the language alone, before briefing them, because it took the code to be all in managed languages. The plugin's report spec forbids adding that the lens does not apply to such code, or presenting the prune as something the researchers or the verification panel did.